An IT director's organization signed a Business Associate Agreement (BAA), the healthcare compliance contract, with Anthropic last year. Developers now ask to use Anthropic's coding agent, and he needs to know whether the signed agreement reaches that tool.

An executed BAA extends to Claude Code in two configurations, and which one he can use depends on what is available for his organization. One is the HIPAA configuration, which covers local sessions in the Claude Code CLI or the Code tab in Claude Desktop with a Claude for Enterprise account, once the organization has HIPAA enabled and the required configuration applied. The other is Claude Code with Zero Data Retention (ZDR) enabled for the relevant organization.

He shouldn't assume the second route is open, because ZDR isn't available for all organizations. His next step is to find out which of the two his organization can use.